**Q: New to this: what does CMEK mean for the "unified Claude experience" on Claude Enterprise? We use it on phones and schedule tasks in it.**

The unified Claude experience brings chat and Cowork together. With customer-managed encryption keys (CMEK), its chats are encrypted with your key on the web, in Claude Desktop, and in the mobile apps. Scheduled tasks are covered as well: each task's name, its instructions, and the content of its runs.

The trade-off is in monitoring. OpenTelemetry export from Cowork sessions in the cloud is off under CMEK. In the unified experience, that includes cloud runs of scheduled tasks and the part of a chat that runs in the cloud.